**Administrator runbook: allowing the Claude Console app in the Google Admin console**

People who use Claude Models on Google Cloud (Anthropic managed) can be blocked from the Claude Console until their Google Workspace or Cloud Identity administrator allows it. The procedure requires the **Service Settings** privilege.

1. In the Google Admin console, open **Security > Access and data control > API controls** and click **Manage App Access**.
2. Under **Configured apps**, click **Configure new app**.
3. Enter this client ID, click **Search**, and click the app in the results:

   ```text
   713353885684-ipfv4m15r2hpjl35kb76napu1lghk3mc.apps.googleusercontent.com
   ```

4. Set **Scope**. For just the holders of `roles/claude.admin`, click **Select org units**, click **Include organizations**, select each organizational unit they belong to, and click **Select**. For everyone, keep the top organizational unit selected. Click **Continue**.
5. Set **Access to Google data**, then click **Continue**. With **Specific Google data**, the app may request only the scopes you list, so list all three:

   ```text
   openid
   email
   https://www.googleapis.com/auth/claude.api
   ```

   The `email` scope is also written `https://www.googleapis.com/auth/userinfo.email`. **Limited** and **Trusted** are the other options.
6. Review the settings and click **Finish**.

Two situations shorten the start. When the app is already among **Configured apps**, point to it and click **Change access** in place of steps 2 and 3. When someone has requested access, skip **Manage App Access**, click **Apps pending review**, point to the app, and click **Configure access**. Steps 4 and 5 are unchanged in both.

Changes may need as long as 24 hours, so an "Access blocked" page (`access_not_configured`, `admin_policy_enforced`) can persist for a while after **Finish**.